Keepable data is a priority in `/claude-api build-eval`, the workflow for building an eval (a set of inputs, a way to run the app on them, and a way to grade outputs) for a Claude-powered application. When the production inputs behind an eval must later be deleted, the eval cannot be re-run next quarter. The workflow ranks such a set below a synthetic set that the team is able to keep, even though production transcripts are otherwise the highest-fidelity input source.